**The four layers of Claude Tag customization**

Claude Tag, Claude's presence in Slack channels, is shaped by four layers, and each is set in a different place. Connectors are the systems Claude can reach. Plugins and skills teach it to use a tool or follow a process. Custom instructions give standing guidance, and channel memory holds facts Claude saves while working. The layers split into two groups: connectors and plugins decide what Claude can do, and instructions and memory shape how it does it.